Every morning, a firmware engineer opens Claude Code on Microsoft Foundry and immediately switches the session back to asking permission, because he is working in unfamiliar code and wants to see each change first. He would like it to start that way.

Claude Code lets him choose the starting permission mode, which decides what Claude can do without asking. On Amazon Bedrock, Google Cloud's Agent Platform, Microsoft Foundry, and Claude apps gateway sessions, interactive terminal and VS Code sessions start in something other than auto mode when `permissions.defaultMode` is set:

```json
{
  "permissions": {
    "defaultMode": "manual"
  }
}
```

The CLI accepts `manual` as an alias for `default`, the config value of Manual mode, in which Claude Code asks before most edits, shell commands, and network access. In the VS Code extension, he can alternatively pick a mode from the mode indicator.